**Owner says the old CA is revoked. Anything left for me? Claude Enterprise MCP tunnel, Helm, `caSecret` with a CA and key we supplied.**

One task remains. In each cluster, delete the Kubernetes Secret that held the old certificate authority (CA). You recorded its name earlier, when you read it from `certificates.caSecret` before pointing that value at the new Secret. Use that recorded name, and repeat the deletion in every cluster that runs an install.

Two Secrets stay where they are:

- `mcp-tunnel`
- the Secret that `certificates.caSecret` names now, which holds the new CA

If you repeated a step and ended up with an unused new Secret, it goes in the same pass. This cleanup belongs to Helm installs where you supplied both the CA and its key.